**Reading the responses: `project_tag_value` and `project_tags`**

The beta Admin API for Claude Enterprise project tags (`ce-project-tags-2026-10-09`, sent automatically by the SDK) labels claude.ai projects with a tag key and a value. Three Python SDK calls return two object types.

**`project_tag_value`** describes one value on a tag key's list. It comes back when you add a value that is missing from a tag key that accepts only listed values. Values are visible to the whole organization, so they must hold nothing sensitive.

```python
tag_value = client.beta.organization.apps.project_tag_keys.values.create(
    "tkey_011CApj74oBi3YEPAowfXi4W",
    value="CC-4410",
)
```

```json
{
  "type": "project_tag_value",
  "project_tag_key_id": "tkey_011CApj74oBi3YEPAowfXi4W",
  "value": "CC-4410",
  "created_at": "2026-12-01T17:15:42Z",
  "archived_at": null
}
```

The first argument is the tag key's ID. A timestamp in `archived_at` marks the value as archived. Repeating the request is safe, since a value already on the list is returned unchanged.

**`project_tags`** describes one project:

```json
{
  "type": "project_tags",
  "claude_project_id": "claude_proj_01KGp4eZNug9ri4kE35RSppq",
  "tags": {
    "cost_code": "CC-4410",
    "team": "research"
  }
}
```

Two calls produce it:

| Call on `client.beta.organization.apps.projects.tags` | Purpose | What `tags` holds |
|---|---|---|
| `update(project_id, tags={...})` | Set or change tags | Every tag on the project after the change |
| `retrieve(project_id)` | Check a change, or look before making one | The current tags, or `{}` when there are none |

An `update` response can show more tags than the request sent, because the request alters only the tags that it names and the response reports the whole set. One refused tag causes the entire update to change nothing.